Status, quotes, files and measurements make up the full job detail that a roofer can see when asking Claude to locate and open a project or customer record. A look at the sales pipeline, the dashboard or the leaderboard can be requested in the same chat. These lookups draw on the Trussi roofing CRM (customer relationship management system), and the Claude marketplace plugin whose listing offers them is Trussi AI.